Show the shape once, then say what to apply it to: a prompt built this way keeps the layout separate from the subjects Claude must write about. In Anthropic's market-intelligence example the subjects are AcmeGiant and AcmeDataCo, and neither appears in the sample. The sample is one `<competitor>` block under the stand-in name "Rival Inc", after which Claude is asked to analyze the two real targets "using this format." This specimen-then-items arrangement is how the example applies the technique of constraining with examples.